`after_id` advances through the Activity Feed of Anthropic's Compliance API: set it to the previous response's `last_id` and the next, older page arrives. `before_id`, set to `first_id`, returns to the previous page. One request may carry only one of the two. Paging ends when `has_more` is `false`, and a page with fewer than `limit` entries can still have more behind it.

```bash
curl --fail-with-body -sS -G \
  "https://api.anthropic.com/v1/compliance/activities" \
  -H "x-api-key: $ANTHROPIC_COMPLIANCE_ACCESS_KEY" \
  -H "anthropic-version: 2026-10-21" \
  --data-urlencode "limit=2" \
  --data-urlencode "after_id=$LAST_ID"
```